**Q: Several people at our agency are having trouble with Claude this morning. Is there a page I can check for an outage, and does it cover the government version?**

Yes on both counts. Service status is published at [status.claude.com](https://status.claude.com), and the entry to look under is Claude for Government. That is the listing for agencies whose users work in Claude Desktop connected to Claude for Government. If the trouble needs reporting, an administrator can contact the agency's Anthropic representative or use the **Support** link in the footer of the admin portal, which is the browser-based site where Claude for Government is administered.